# From SHOULD to MUST: the background of MCP SEP-2260

**The gap in November 2025.** The 2025-11-25 Model Context Protocol (MCP) specification described sampling as LLM calls that occur nested inside other MCP server features, yet its transport rules were softer than that description. Two passages on the Streamable HTTP transport mattered.

The first covered replies to a POST request. A server was permitted to send JSON-RPC requests and notifications before its response, and these SHOULD relate to the client request that started the exchange.

The second covered the optional GET stream, which uses Server-Sent Events (SSE). There a server could also send requests and notifications, which SHOULD be unrelated to any client request running concurrently. This allowed "unsolicited" requests, but since use of the stream was entirely optional, server authors could not count on it.

**The intent behind the features.** Server requests were meant to be reactive and nested. Sampling provides LLM help during a tool call, resource request or prompt. Elicitation gathers extra user input required to complete an operation. List roots identifies shared storage locations.

**The proposal of 2026-02-16.** The MCP Transports Working Group created SEP-2260, "Require Server requests to be associated with a Client request", on the Standards Track, and Caitie McCaffrey sponsored it. It made association with a client request a MUST for `roots/list`, `sampling/createMessage` and `elicitation/create`, with `ping` excepted.

**The evidence from practice.** A scan of GitHub showed that existing implementations already worked this way, apart from one repository that belonged to the SEP author and used a contrived scenario.

**Its standing.** SEP-2260 reached Final status and is preserved as accepted. Protocol changes made after finalization are not reflected in it, so authoritative requirements come from the current specification and its changelog.